Exchange a Zoom authorization code as soon as it arrives in the app's callback, and never cache it: this is the fix given by the OAuth token lifecycle guide in the partner-built Zoom plugin. Each code works one time only and expires after 5 minutes, so a delayed exchange or a second attempt with the same code fails. The guide's debugging notes list that failure as "Invalid grant" (4733).